A courier dispatch desk's Ruby tool asks Claude about the weather at the pickup city. After the first step, a second city joins the route and the answer needs more space. The developer tried passing an array of new messages.

Between steps of the Ruby SDK's tool runner (beta) for the Claude API, `feed_messages` injects follow-ups, and it takes a splat, not an array. Request parameters change in place through `runner.params.update`:

```ruby
message = runner.next_message
runner.feed_messages({role: "user", content: "Also check Boston."})
runner.params.update(max_tokens: 2048)
runner.run_until_finished
```

This pattern doesn't take over message history, because it happens between `next_message` calls. Reassigning `runner.params[:messages]` or calling `feed_messages` counts as a takeover only from inside an `each_message` or `each_streaming` block.